**Same `preflight` flags on GKE and EKS?**

No. The check for a Claude Managed Agents sandbox install takes two more flags on GKE, `-claim-mode direct` and `-api-version auto`:

```sh
# GKE
ANTHROPIC_ENVIRONMENT_KEY="$KEY" ANTHROPIC_ENVIRONMENT_ID="$ENV_ID" ANTHROPIC_BASE_URL="$BASE_URL" \
  cma-dispatcher preflight -namespace cma -skip-network-probe -claim-mode direct -api-version auto
# eks, generic
ANTHROPIC_ENVIRONMENT_KEY="$KEY" ANTHROPIC_ENVIRONMENT_ID="$ENV_ID" ANTHROPIC_BASE_URL="$BASE_URL" \
  cma-dispatcher preflight -namespace cma -skip-network-probe
```

Both forms carry `-skip-network-probe`, which is needed until the network probe exists. On GKE, `preflight` also fails when the Agent Sandbox add-on's schema is too old to store `networkPolicyManagement`. Run either form from your own machine with your kubeconfig, using a base URL that the machine can reach.